Whenever a parking garage support bot finishes provisioning a client, its pipeline fires off a "hello" message to prove that the connection works. The newest client, a city-center garage operator, brings its own bucket and also its own key, and the pipeline's hello is scheduled between the bucket step and the key step.

That order is wrong for Enterprise Frontier Safeguards (EFS) on Claude Platform. When the customer uses a key, its linked workspace (the workspace tied to that customer's user profile) must receive no request until the key is attached, and a test request counts.

The developer has two valid layouts in the Admin API. One puts the key in the same request that attaches the bucket. The other attaches the key in a later request. In both, the hello message moves to after the key is attached.